**What `/plugin-authoring` is in Claude Code**

*Question:* I want Claude to write a mod for me. Someone said I must run `/plugin-authoring` first or it won't have the reference. True? I never installed anything by that name, either.

*Answer:* Running it yourself isn't a must. `/plugin-authoring` loads the reference that Claude works from when it writes a mod, and Claude can load that reference on its own when you ask for a mod. Typing the command loads it explicitly.

It appears without an install because it is a skill from a built-in plugin. If you don't want it, turn that plugin off in `/plugin`. The command requires Claude Code v2.1.287 or later.